**Q: Is Unicorns Exchange allowed to sell Anthropic shares?**

It is not. Anthropic's Help Center article on unauthorized stock sales and investment scams, originally published February 11, 2026, names Unicorns Exchange as a firm not authorized to buy or sell Anthropic shares. That covers both sides of a trade, so it matters whether you are being offered shares or being asked to sell ones you hold. Any sale or transfer of Anthropic stock, or of an interest in Anthropic stock, offered by a firm on that list is void, and Anthropic will not recognize it on its books and records. Anthropic updates the list periodically, and removal of a firm would not signal approval of any related investment vehicle.